The scientific-problem-selection skill in Anthropic's bio-research plugin guides scientists through picking and planning research projects, and its longest listed horizon for expected outcomes is two years. Four outcomes appear at that point. The scientist is expected to have published results or made strong progress, to have avoided dead-end projects, to have a career aligned with their goals, and to have spent their time well, which the skill words as "Time well-spent".